**If I swap my login for a personal key scoped to the workspace, do the role limits in Terraform go away?**

They don't. On the Claude API, a workspace-scoped personal key used with the Anthropic Terraform provider is still limited by your role, and that includes skills and reading environments.

For a login, the requirements vary across Claude Managed Agents resources. Skills are the strictest: you need at least a developer role just to read them. Memory stores and memories are the loosest, needing no developer role. Agents, deployments, vaults, vault credentials and environments sit in between, since a lower role such as user or billing can read them but changes need at least a developer role.